Identical tool definitions with their keys in a new order can be enough to make a resumed Claude turn fail, and `output_config` is just as sensitive as `tools`. A database or JSON library may do the reordering. A separate failure follows a server timeout or `max_tokens` stop: if the next request changes a field such as `thinking.block_binding` and Claude sees different blocks as a result, that request is rejected. In both situations the beta feature Resumable Messages uses the name `resumption_request_changed`.